# The Console says your service account no longer exists: what to do

You open your OAuth app in the Claude Console and see that message beside a **Delete app** button. The app uses Linked billing, the beta Claude API feature that lets customers pay for Claude usage through their own Claude organization, and its operator service account (the only account that can bill linked customers) has been archived.

You don't need to delete the app; it needs a new operator. Until it has one, nothing can bill as the app and `auth.claude.com` refuses all code exchanges.

**Check the default workspace first.** If it is archived as well, the Console cannot select a new service account. Contact Anthropic support.

**Schedule with customers.** Each customer needs someone with the Admin or Billing role to link again, so agree on a time before you start.

**Then work through these steps:**

1. Unlink every linked customer in the Console. The unlink endpoint won't work, since it needs the archived account.
2. Create another service account along with its federation rule, which lets your back end call the Claude API as that account. The account must be a member of the app's default workspace.
3. Open the **Client authentication** tab and click **Change** under **Operator service account**. Select the new account and click **Change service account**.
4. Switch your back end to authenticate as the new account, then wait a few minutes.
5. Have each customer link again using their existing user profile. Overwrite the earlier connection ID and OAuth tokens with the new ones.